**Q: Which secrets and config objects do I have to create for the Kubernetes deployment in the Claude Agent SDK hosting cookbook?**

Three secrets and one ConfigMap go in the `claude-agent` namespace. `anthropic-api-key` holds `ANTHROPIC_API_KEY`. `gateway-tenants` holds `GATEWAY_TENANTS`, a list of token:tenant pairs with tokens from `openssl rand -hex 16`. `egress-proxy-tls` holds `ca.crt`, `proxy.crt` and `proxy.key`. The `agent-config` ConfigMap carries `AGENT_IMAGE` and `STANDBY_POOL_SIZE`, which the example sets to 2. Here `$REG` is your registry path:

```bash
kubectl -n claude-agent create secret generic gateway-tenants \
    --from-literal=GATEWAY_TENANTS="$(openssl rand -hex 16):tenant-a,$(openssl rand -hex 16):tenant-b"
kubectl -n claude-agent create configmap agent-config \
    --from-literal=AGENT_IMAGE=$REG/agent:latest \
    --from-literal=STANDBY_POOL_SIZE=2
```